**Comparison: Remote Control and self-hosted environments in Claude Code**

Remote Control and self-hosted environments are different Claude Code features, and Anthropic drew the distinction when it announced the public beta of self-hosted environments on August 6, 2026. Remote Control lets developers continue, from a phone or browser, sessions that are running on their own machines. A self-hosted environment runs sessions on shared infrastructure that the organization's platform team operates.

| | Remote Control | Self-hosted environments |
|---|---|---|
| Where the session runs | The developer's own machine | Shared infrastructure operated by a platform team |
| Who can use it | Tied to the user who ran `claude` | Any user |

Remote Control has one further limit: a session ends when the developer's machine stops running it.

A self-hosted environment accepts sessions started from the web, mobile, desktop or a routine, and it runs them inside the organization's network alongside internal services, toolchains and security controls. Sessions from every supported surface route to the same environment. An organization therefore sets it up once, and it works wherever the team starts a session.

Sharing infrastructure does not mean sharing working files. Sessions in a self-hosted environment are picked up by long-lived processes called runners, and one runner can serve several sessions. Every session still gets its own checkout, which keeps the work of different developers and accounts isolated.